Someone writing their first few Claude skills (custom instructions stored in a SKILL.md file) can get guided help with structure. One tool walks the author through the process: it poses clarifying questions, proposes ways to improve the description, and assists with formatting the instructions properly. That tool is itself a skill, named skill-creator. Anthropic's November 19, 2025 guide "How to create Skills" describes it as particularly valuable at this early stage and lists two places to get it: directly through Claude.ai, or from the Skills repository on GitHub.